The `input` field of a computer use `tool_use` block holds the arguments for the action Claude requests through `computer_toolset_20260801`. Its contents depend on the member tool (the individual action) given in `name`. A `left_click` example carries `{"coordinate": [512, 742]}`, a `type` example carries `{"text": "pictures of cats"}`, and a `screenshot` example has the empty object `{}`.

```json
{
  "type": "tool_use",
  "id": "toolu_01WkoTUvSHDzTBu2xnGk8Ep8",
  "name": "left_click",
  "toolset_name": "computer",
  "input": { "coordinate": [512, 742] }
}
```